Get Workspace on Claude Platform on AWS retrieves one Workspace from the host `aws-external-anthropic.$AWS_REGION.api.aws`. The request is signed with AWS SigV4, the AWS request-signing scheme that curl applies through `--aws-sigv4`. The `--user` option supplies the access key ID and secret access key, `x-amz-security-token` carries the session token, and an `anthropic-workspace-id` header is sent along with `anthropic-version`.

```bash
curl https://aws-external-anthropic.$AWS_REGION.api.aws/v1/organizations/workspaces/$WORKSPACE_ID \
    -H 'anthropic-version: 2026-10-21' \
    --aws-sigv4 "aws:amz:$AWS_REGION:aws-external-anthropic" \
    --user "$AWS_ACCESS_KEY_ID:$AWS_SECRET_ACCESS_KEY" \
    -H "x-amz-security-token: $AWS_SESSION_TOKEN" \
    -H "anthropic-workspace-id: $ANTHROPIC_AWS_WORKSPACE_ID"
```